`execution_identity`, the agent field holding the IAM role that scheduled deployment runs use on Claude Platform on AWS, has two restrictions on how its role is set. It can be set only at the moment the agent is created, and the Claude Console cannot set it. For a Claude Managed Agents agent that already exists without a role, the remedy is to create another agent that has one and use that agent in the scheduled deployment (beta).